**Q: I've used MCP integrations before, and I expect the Zoho Projects plugin for Claude has a tool for deleting tasks along with creating and updating them. Correct?**

That expectation doesn't match the plugin's Claude marketplace listing, which shows no delete or trash tool for tasks. The Zoho Projects plugin for Claude manages tasks with five MCP tools: getTasksByPortal, getTasksByProject, getTaskDetails, createTask and updateTask. As the names indicate, tasks can be fetched by portal or by project, and there is a separate tool for task details. Creating and updating are handled by createTask and updateTask. The one trash tool among the plugin's 24 is trashProject, which is a project tool and is listed alongside restoreProject.